An open-source maintainer, Kwame, wants to help a contributor who has low vision and relies on speech output. He adds this to the repository's `.claude/settings.json`, but the contributor's Claude Code output looks the same as before:

```json
{
  "axScreenReader": true
}
```

`axScreenReader` turns on Claude Code's screen-reader mode, which renders flat text without decorative borders or animations. Claude Code ignores the key in project and local settings. A repository can't switch the mode on or off, and moving the key to a personal `.claude/settings.local.json` would fail in the same way.

The key takes effect from user settings, from managed settings deployed by an organization, or from a file passed with `--settings`. The contributor should place it in their own `~/.claude/settings.json`, and Kwame can remove it from the repository.